**Charge patches and hydrophobic patches compared**

The developability reference of Anthropic's Binder Gauntlet skill, used to check de novo miniprotein binders, describes two kinds of surface patch. Both rely on SASA (solvent-accessible surface area), but they select and group atoms differently.

| | Charge patch | Hydrophobic patch |
|---|---|---|
| Residues considered | K and R (+1), H (+0.1), D and E (−1) | A, V, I, L, M, F, W, Y, P, and C if present |
| Exposure basis | side chains with relative SASA > 25% | exposed side-chain atoms, from per-atom freesasa SASA on the binder alone (complex model with the target deleted) |
| Grouping | exposed charged atoms clustered by distance, for example single-linkage at 6–8 Å | connected set of atoms within about 5 Å |
| Reported | largest positive and largest negative patch, each as residue count and solvent-exposed area in Å² | largest patch area and total exposed hydrophobic area |

The charge analysis therefore names two largest patches, one for each sign. The hydrophobic analysis names one largest patch and adds a total over all the exposed hydrophobic area.

Charge also has whole-protein measures alongside the patches. Claude computes pI (isoelectric point) and net charge at pH 7.4 with biopython ProtParam, or alternatively with the Henderson–Hasselbalch equation and standard pKas. Histidine, which counts as only +0.1 in the patch calculation, gets its own tally: the His count is reported both overall and at the interface. The reference asks for this because binding can be pH-sensitive, and tumour and endosomal pH are acidic.